GA4 Audit by Markifact is a plugin listed in the Claude plugin marketplace on claude.com. Its job is to audit Google Analytics 4, abbreviated GA4, from inside Claude. The unit that it examines is a GA4 property. Markifact's listing describes a set of 58 checks that the plugin runs against that property, along with fixes that it makes after the user approves them.